**I planned to branch on the error text when our AWS workload's Claude API token exchange fails: one path for a bad issuer, another for a bad audience. Which messages should I expect?**

The response won't support that plan. A denied Workload Identity Federation (WIF) exchange, in which an AWS or EKS identity token is traded for an Anthropic access token, comes back as an opaque `401` with the type `authentication_error` and the message `Authentication failed`. The reason for the denial is left out.

To learn why a token was refused, open the authentication history page in the Claude Console at `https://platform.claude.com/keys/workload-identity?tab=history`, which shows the deny reason. Two frequent findings are an `iss` mismatch for tokens issued by AWS STS and an `aud` mismatch for EKS projected tokens.